A handover note at a small brewery reads: "Hourly fermentation agent should use the tank-notes memory store. Couldn't find the option." The agent's environment runs on the brewery's own machine, and the previous developer had looked only in the web interface.

The combination is supported. A scheduled deployment in Claude Managed Agents (beta, header `managed-agents-2026-04-01`) creates a session each time its cron schedule fires, and one that targets a self-hosted environment can attach `memory_store` resources. Two conditions apply. An SDK worker is required, and the attachment must be made through the API or SDK, because the Console's deployment form doesn't offer memory stores for self-hosted environments.

The route for the new developer is `client.beta.deployments.create(...)` in Python or a POST to `https://api.anthropic.com/v1/deployments`. The `file` and `github_repository` resource types are different: they need a cloud environment.